**Q: My Claude agent runs long jobs with many steps. Is there a way to tell it roughly how many tokens it has for the entire job so it can pace itself?**

Task budgets on Claude Platform are built for that. A task budget hands Claude a token budget that spans the full agentic loop, and it helps the model regulate its own spending during long agentic tasks. The budget is advisory, meaning it serves as guidance for the model.

It's a separate feature from the effort parameter. Effort, set with `output_config.effort` in the Messages API, is a level such as `low` or `high` that controls how much work goes into a response, while a task budget concerns tokens across the whole loop.